On Sunday evenings, a part-time trader named Lucía plans her week. She reviews chart indicators, catches up on headlines and checks which scheduled events lie ahead. She would like to know whether the CoinMarketCap plugin for Claude has tools for each step.

Its tool list in the Claude marketplace includes these six:

```
get_crypto_technical_analysis
get_crypto_marketcap_technical_analysis
get_crypto_latest_news
trending_crypto_narratives
get_upcoming_macro_events
us_equity_upcoming_event_calendar
```

The names fall into pairs that follow Lucía's routine. Two refer to technical analysis, which the listing says can be done with moving averages, MACD, RSI and Fibonacci levels. `get_crypto_latest_news` and `trending_crypto_narratives` refer to news and narratives. The final pair refers to upcoming events, and `us_equity_upcoming_event_calendar` names US equities, although the plugin is about cryptocurrency.